**Q: I'm setting up Claude Desktop for my team for the first time. Can I control whether people can take screenshots of other apps or share files they have open elsewhere?**

Claude Desktop v3.6556.1 (2026-10-22) added a separate boolean managed key for each. `quickEntryScreenshotsEnabled` allows screenshots of the screen and other apps, and `quickEntryFileSharingEnabled` allows sharing files open in other apps. Use those names when you deploy through MDM, meaning a plist or the registry.

If you use JSON instead, in a local file or bootstrap remote configuration, both live under `workspace.quickEntry` as `screenshotsEnabled` and `fileSharingEnabled`. This example sets both to `false`:

```json
{
  "workspace": {
    "quickEntry": {
      "screenshotsEnabled": false,
      "fileSharingEnabled": false
    }
  }
}
```